**Q: Nightly job, nobody watching. What do I answer when a tool asks for approval?**

*Our Go worker drives a Claude Managed Agents session at 3 a.m. Can it just say yes to every paused tool call?*

Deny when unattended. A tool confirmation's `Result` in the Anthropic Go SDK takes one of two constants, Allow or Deny. Begin with Deny and move to Allow only when your own approval function returns true:

```go
result := anthropic.BetaManagedAgentsUserToolConfirmationEventParamsResultDeny
if approve(current) {
    result = anthropic.BetaManagedAgentsUserToolConfirmationEventParamsResultAllow
}
```

You write `approve` yourself, with the signature `approve(e anthropic.BetaManagedAgentsStreamSessionEventsUnion) bool`. It can ask a person or apply a rule of your own to the paused event (`current`, from `stream.Current()`). Then put `result` in the `Result` field of the `OfUserToolConfirmation` event you send through `client.Beta.Sessions.Events.Send`.